A startup founder has sketched four separate assistants on a whiteboard: one for engineering, one for research, one for finance, and one for marketing. He wonders whether each really needs its own build. Anthropic once expected agents in different domains to look very different, and according to its January 22, 2026 article on Agent Skills, the industry initially embraced domain-specific agents, each seeming to need its own tools and scaffolding.

Anthropic's view changed as models improved in intelligence and agent capabilities progressed. It came to see code less as just one use case and more as an interface through which agents can do almost any digital work. Instead of building a separate agent for every domain, Anthropic said it now builds general agents that work through code.